**Rejected Workload identity provider or Service account to act as value**

**Workload identity provider** and **Service account to act as** are fields in Claude Tag's **Connect a Google Cloud identity** dialog. When the dialog rejects one of them, the value doesn't match the form that the field describes. The usual causes are a resource name carrying the project ID instead of the project number, or a service account that is a default one.